`authorization_endpoint` keeps a browser-reachable hostname in split metadata, the Claude Enterprise method of editing OAuth documents for an MCP tunnel. Claude's entries use the tunnel hostname of the authorization server's route: `issuer`, the token and registration endpoints, and any revocation or userinfo endpoint. `jwks_uri` and any introspection endpoint remain on a hostname the MCP server can reach. Keep `S256` listed.

```json
{
  "issuer": "https://auth.abc123.tunnel.anthropic.com",
  "authorization_endpoint": "https://sso.example.corp/authorize",
  "token_endpoint": "https://auth.abc123.tunnel.anthropic.com/oauth/token",
  "registration_endpoint": "https://auth.abc123.tunnel.anthropic.com/oauth/register",
  "code_challenge_methods_supported": ["S256"]
}
```